**`microsoft_login_domains` (setting update type)**

`microsoft_login_domains` marks an entry in the `updates` array of a `parent_organization_settings_updated` activity, returned by the Claude API endpoint `GET /v1/compliance/activities`. The entry records a change to the list of the parent organization's verified email domains for which Microsoft sign-in is enabled. Both `current_value` and `previous_value` are optional arrays of strings, holding the domains after and before the change. Here a second example domain was added:

```json
{
  "type": "microsoft_login_domains",
  "current_value": ["example.com", "example.org"],
  "previous_value": ["example.com"]
}
```